Each key in a task's `inputRequests`, the set of server-to-client requests that an asynchronous MCP task is waiting on, MUST be unique over that task's lifetime under SEP-2663, the Tasks Extension proposal created 2026-04-27. A server MUST NOT reuse a key after a response for it has been delivered, and MUST NOT use one key for two distinct requests. As a result, `inputResponses` always refer to the request the client expects, deduplication across polls is unambiguous, and servers can ignore responses to unknown or already-satisfied requests. The SEP is historical, and the current specification is authoritative.